**Q: My MCP app has to remember things between calls. Doesn't a stateless protocol kill that kind of app?**

It doesn't. SEP-2575, "Make MCP Stateless" (a Model Context Protocol proposal created 2025-06-18, status Final), says protocol-level statelessness does not stop you from building stateful applications on top. HTTP is its example: HTTP is a stateless protocol, and most of the web is built on it. What changes is where the state lives. It cannot exist in the protocol itself. The request should specify the state, or failing that, carry a reference to state that the server or client tracks. Your app can keep remembering things, with each request supplying the state or a reference to it.